"Who decided we're 'direct', and what does that even look like in a sentence?" asks a skeptical product director reviewing draft brand guidelines. The guideline template of the Brand Voice plugin, built by Tribe AI for Claude Cowork, has a place for that answer. Its "We Are / We Are Not" table pairs voice attributes with counterparts to avoid, and each "We Are" attribute is then detailed in five fields:

- **What it means**: a detailed description.
- **How it shows up**: specific behaviors in content.
- **What to avoid**: the "We Are Not" counterpart, expanded.
- **Evidence**: a source quote or pattern, with citation.
- **Confidence**: High, Medium or Low.

The block repeats for every attribute. The director can read the Evidence field to see where the trait came from and the Confidence field to see how firmly it is rated.